The RailCore connector, which answers Indian Railways questions in Claude, lists seven tools beyond its train, station, seat, fare and PNR lookups:

```
list_my_trips
list_my_watches
stop_watching_train
get_my_preferences
set_my_preferences
read_ticket_text
railmadad_complaint_draft
```

All seven names appear in RailCore's listing in the Claude marketplace on claude.com. Five of them refer to a user's trips, train watches and preferences.